# Readiness audit for an MCP-connected agent headed to Claude Sonnet 5.6

Use this audit on a Messages API agent that sends `thinking` blocks back. Claude Sonnet 5.6 applies a prefix check: the system prompt, tools and messages before a returned block must be unchanged, or the request fails by default with a 400 error.

**Who owns the history?** If a product such as the Claude Agent SDK manages it, there might be nothing to change. Otherwise, check your code for edits to earlier turns.

**Has each edit been replaced?** The goal is an append-only conversation, reached before the switch. Instructions or tools, for example, can be changed without an edit.

**Can the MCP server's tool list change?** If so, pin the list, because tools belong to the checked prefix.

**Which model produced the passing test results?** Results from the current model don't count. Claude Sonnet 5.5 and Haiku 5.5 might accept the same request that Sonnet 5.6 rejects. Claude Sonnet 5, Sonnet 4.6, Sonnet 4.5, Sonnet 4 and Haiku 4.5 don't run the check.

**Did the Sonnet 5.6 test run in a batch?** Repeat it outside one. By default, a failing batch item returns no error, and the API can drop its failing blocks.

**When do migration changes to the system prompt or tools land?**

| Starting model | Timing |
| --- | --- |
| Claude Sonnet 5.5, Haiku 5.5 | In new conversations, because the check also covers these models' thinking blocks |
| Claude Sonnet 5, Sonnet 4.6, Sonnet 4.5, Sonnet 4, Haiku 4.5 | As you switch; also drop the failing blocks if a conversation already holds blocks from a model with preserved thinking |